Take the eleven models that Amazon Bedrock (bedrock-runtime) lists for classifier refusals, meaning Messages API responses with the `stop_reason` value `refusal` after a safety check declines, and remove Claude Mythos 5.2 and Claude Mythos 5.1. Nine models remain: Claude Haiku 5.5, Claude Sonnet 5.5 and 5.6, Claude Opus 5, 5.5 and 5.6, and Claude Fable 5, 5.1 and 5.2. The result is exactly the Messages API list for Claude Platform on AWS.